`Cross-matter context` is a setting in the practice-level CLAUDE.md of the employment-legal plugin, part of Anthropic's claude-for-legal repository. The plugin's matter-workspace skill, which gives each client engagement a separate workspace, tells Claude never to read across matters unless this setting is `on`. With any other state, Claude is not to pull content from one matter's workspace while working in another.